A user might ask Claude for data access, for help troubleshooting a pipeline, about a stale dashboard, for an assertion about a root cause, or for a product or pricing recommendation. Anthropic treats all five as out of scope for its warehouse analytics agent: Claude should send them to the team that owns the matter, without answering or guessing. The list appears in the warehouse skill skeleton in the appendix of "How Anthropic enables self-service data analytics with Claude," dated June 3, 2026.